On Google Cloud (Anthropic managed), the beta Create Skill Version method is called at `claude.googleapis.com`. The URL holds the project, the `global` location and the workspace ID, followed by `invoke` and the skill's versions path. The bearer token comes from `gcloud auth application-default print-access-token`, and the body is multipart form-data.

```bash
curl https://claude.googleapis.com/v1/projects/$ANTHROPIC_GOOGLE_CLOUD_PROJECT/locations/global/workspaces/$ANTHROPIC_GOOGLE_CLOUD_WORKSPACE_ID/invoke/v1/skills/$SKILL_ID/versions \
    -H 'Content-Type: multipart/form-data' \
    -H 'anthropic-version: 2026-10-21' \
    -H "Authorization: Bearer $(gcloud auth application-default print-access-token)" \
    -F 'files[]=@/path/to/file'
```